**Q: I keep spotting similar triangles and equal angles in my diagrams but never know what to do with them. What does the math-olympiad plugin suggest?**

A: Two entries in the solver heuristics file of Anthropic's math-olympiad plugin apply. For triangles, it notes that two directly similar triangles are related by a spiral similarity, which is a rotation combined with a scaling about a fixed point. The advice is to find that point, since it often lies on a circle already in the figure.

For angles, it recommends angle chasing with a few facts: cyclic quadrilaterals give equal angles, the tangent-chord angle equals the inscribed angle, and four points are concyclic if and only if opposite angles sum to π. Solvers chase angles until enough equalities force concyclicity.